The benefit of message threads, a Claude Messages API beta in which the server briefly keeps the conversation, shows up in request size and latency. Requests shrink because they carry only new messages. Time to first token, the wait before output begins, stays lower and more even while the conversation lengthens. The reason is that most of the uploading, validation and tokenization applies only to the latest turn, where a threadless request repeats that work for the entire history. Long agent loops gain the most.